**How do I tell which developer a Claude Code telemetry record came from?**

Two attributes identify the developer in the OpenTelemetry records that Claude Code in the terminal sends to the collector set in the Enterprise Admin Console's **OTLP endpoint** field.

- `process.owner` holds the computer's user name and is on every record.
- `enduser.id` is included unless **End-user attribution** is off. Its value is the name from the developer's sign-in to your gateway, your identity provider, or Microsoft Entra ID. Failing that, it's the email address of their account.

Turning off **End-user attribution** removes `enduser.id`, but records still carry the computer's user name in `process.owner`.